The prompt template in the Claude Cookbook recipe "Building a moderation filter with Claude" (published March 3, 2024) starts by casting Claude as a content moderation expert. It then lists a BLOCK CATEGORY and an ALLOW CATEGORY, and after them supplies the text to be categorized inside `<user_text>` tags, where `{{USER_TEXT}}` is a placeholder for the real text. The template begins like this:

```text
You are a content moderation expert tasked with categorizing user-generated text based on the following guidelines:
BLOCK CATEGORY:
- [Description or examples of content that should be blocked]
ALLOW CATEGORY:
- [Description or examples of content that is allowed]
Here is the user-generated text to categorize:
<user_text>{{USER_TEXT}}</user_text>
```